**Q: Say a customer is stuck halfway through one of our web forms and phones us. How does the agent actually end up looking at their form with Zoom Cobrowse?**

A PIN connects the two. The Zoom plugin's customer support co-browsing guide (partner-built, in `anthropics/knowledge-work-plugins`) walks through it for a multi-step insurance application. The customer clicks "Get Help" on the form page, and a PIN is generated and displayed. The customer calls support and shares the PIN. Once the agent enters it, the agent sees the customer's form and uses annotation to highlight the next field while the customer fills it in with real-time guidance. Throughout this flow, sensitive fields such as the SSN and medical information stay masked from the agent.